**How to diagnose a OneLogin email mismatch with Claude**

Use this procedure when people in a Claude Enterprise plan or a Console organization with SCIM provisioning cannot reach their seats through OneLogin SSO. The goal is to learn whether SCIM (which provisions seats) and SAML (which carries the login) send Claude the same email.

1. **Find the SCIM source.** In the OneLogin Admin portal, open Applications → [Claude app] → Parameters. Locate the field mapped to the email Claude receives and read the OneLogin value column, which names the user field being sent.
2. **Find the SAML source.** In the same app, open the SSO tab. Click More Actions → Edit SAML Response, or look at the SAML Attribute Statements section, and note the source field of the email attribute.
3. **Compare one profile.** Under Users → [User], put Username and Email side by side. When they differ, a setup that uses one field for SCIM and the other for SAML produces a mismatch. The frequent case is SCIM sending Username, perhaps an employee ID or short name, while SAML sends Email.
4. **Measure the scope.** If most or all provisioned people show the same format difference, the problem is systemic and belongs in the identity provider's SCIM attribute mapping. If one or two people are affected, the cause is likely in those accounts.
5. **Inspect affected profiles.** Open Users → [Affected User] → User Info and check both fields. A Username that is not shaped like a valid email means SCIM may be sending an invalid or non-matching value.

When step 5 turns up short names or IDs, or when a mapped custom user field is blank for some people, the mapping should move to OneLogin's standard Email field. It is built to hold a valid address, which makes it the most reliable source for SCIM and SAML alike.